The /release-notes command arrived in Claude Code 0.2.37 and let users view release notes at any time. That version of Anthropic's terminal coding tool also changed the `claude config add/remove` commands so that they accepted multiple values separated by commas or spaces. The claude config commands were later deprecated, in version 1.0.7, in favor of editing settings.json.